`@modelcontextprotocol/ext-apps` is the SDK for MCP Apps, the official Model Context Protocol (MCP) extension for interactive user interfaces. Its home is the GitHub repository `modelcontextprotocol/ext-apps`. The MCP Apps Working Group maintains the SDK as part of its work on SDKs and reference implementations, which also includes a reference host, example servers, and host integration examples.